**Q: Isn't Claude's "browser use" just computer use pointed at a browser window? Why have two tools?**

They worked at different levels. The browser use tool (`browser_toolset_20260801`), launched on August 19, 2026, operated inside a browser viewport rather than across a whole desktop. It also read the page itself, including the accessibility tree, elements, forms, and tabs, on top of screenshot-and-click control. It shipped as a client toolset, which meant that your application hosted the browser that Claude drove. On the Claude API, it launched for Claude Fable 5, Claude Mythos 5, Claude Opus 5, Claude Sonnet 5, and Claude Opus 4.8. A task that stays within web pages suits browser use, while one that spans a desktop belongs to computer use.